Every workload that federates to the Claude API from Idira Secure Workload Access (SWA) first needs an identifier and a token to carry it. The identifier is a SPIFFE ID, given out by a node group that belongs to an SWA trust domain. SWA then places the ID in a JSON Web Token with a short lifetime. That token is known as a JWT-SVID, or SPIFFE Verifiable Identity Document.